**Reference: how user profile ID problems surface on Claude Platform**

Requests are attributed to an end customer by sending that customer's user profile ID, which starts with `uprof_`, in the `anthropic-user-profile-id` header. Trouble with the ID appears in four different ways.

| Signal | Where it appears | Meaning |
|---|---|---|
| `400`, type `invalid_request_error` | Claude API, Claude Platform on AWS, Claude Models on Google Cloud (Anthropic managed), Microsoft Foundry deployments hosted on Anthropic | The per-request ID check failed |
| `errored` result holding an `invalid_request_error` | Requests inside a message batch | The ID was well formed but failed the rest of the check |
| `404` | A request that continues a message thread | The conversation switched to or from a `passthrough` ID |
| No attribution | Claude Managed Agents sessions | The header is ignored |

**The `400`.** All four listed platforms validate the ID each time a request arrives. A malformed ID is one cause. A Foundry deployment hosted on Anthropic has its own: the organization holding the Foundry resource isn't linked to the organization where the profile was created.

**The `errored` result.** Batch creation looks at the ID's format and nothing more, except when the workspace has a user profile attached. A batch can therefore be created and still have every one of its requests fail.

**The `404`.** A `passthrough` profile is the kind used for a company that buys API access from you. If a threaded conversation moves between such an ID and another ID or none, continuing the thread fails, and the SDK thread helper replays the conversation in a new thread.

**No attribution.** Usage from Claude Managed Agents sessions isn't tied to any end customer, whatever the header says. Teams serving end customers through Managed Agents should contact their Anthropic account team.